**`content_size_bytes` and `content_sha256`**

`content_size_bytes` and `content_sha256` are read-only attributes of the `anthropic_beta_memory` data source in the Anthropic Terraform provider. The first is the size of the memory's `content` in UTF-8 bytes, and the second is a SHA-256 digest of that content. Both are set whatever value `view` has, so a change to the memory can be detected without fetching its text.

```hcl
data "anthropic_beta_memory" "example" {
  memory_store_id = "memstore_..."
  memory_id       = "mem_..."
  view            = "basic" # size and hash are still set
}
```